**Postmortem: the week every session link went dead**

*Background.* Our build bot starts Claude Managed Agents sessions and posts a link in chat so engineers can follow along. Each session has a live trace view in the Anthropic Console, where tool calls and messages appear in real time, at `https://platform.claude.com/workspaces/{workspace}/agents/sessions/{session_id}`.

*What happened.* We moved the bot to an API key from a new staging workspace. Sessions kept running normally, but every posted link opened a "Session not found" page.

*Cause.* The bot had `default` hard-coded as the `{workspace}` segment. That segment must name the workspace the API key belongs to, and `default` is right only for the org's Default workspace. The Console offers no workspace-agnostic session route and does not redirect to the correct workspace on its own.

*Workarounds used that week.* Engineers clicked **Search workspaces** on the error page, which located the session. Others skipped the browser and used the `ant` CLI, the usual tool for inspecting sessions from a shell:

```sh
ant beta:sessions retrieve --session-id "$SID"
ant beta:sessions:events stream --session-id "$SID" --format yaml
```

The first command fetches one session by ID, and the second shows its events live.

*Fix.* Our first idea was to read the workspace from the session response, but that response has no workspace field. We copied the staging workspace's ID from the Console URL bar and stored it as a config value beside the API key. In this TypeScript line, `session` is the object returned by `client.beta.sessions.create()` and `workspaceId` is that config value:

```ts
console.log(
  `https://platform.claude.com/workspaces/${workspaceId}/agents/sessions/${session.id}`,
);
```

*Follow-up.* The key and the workspace ID are now changed together in one configuration commit.